`--renew-before=720h`, appended to the setup component's `renew-cert` command, sets a 30-day threshold for renewing the server certificate of a Claude Platform MCP tunnel (research preview) deployed with Docker Compose and programmatic access. While more than 30 days of validity remain, the command is a no-op, which makes it safe to run on a fixed schedule. Run it from `mcp-tunnel/`:

```bash
docker compose run --rm setup renew-cert --output=dir:/data --renew-before=720h
```